"Where does the model name go?" A contractor wiring Claude into a marina's berth-booking assistant has an `AnthropicClient` ready, but the assistant's C# code accepts only Microsoft's shared chat interface, `IChatClient`, and she can't see how to get from one to the other.

In the Anthropic C# SDK, the bridge is the `AsIChatClient` method, and its argument is the model ID written as a string, for example `"claude-opus-5-6"`. The chat client pipeline is then built by chaining `AsBuilder()`, `UseFunctionInvocation()` and `Build()`. Two namespaces are needed, `Anthropic` and `Microsoft.Extensions.AI`:

```csharp
using Anthropic;
using Microsoft.Extensions.AI;

AnthropicClient client = new();

IChatClient chatClient = client.AsIChatClient("claude-opus-5-6")
    .AsBuilder()
    .UseFunctionInvocation()
    .Build();
```

The bare `new()` configures the client from the `ANTHROPIC_API_KEY`, `ANTHROPIC_AUTH_TOKEN` and `ANTHROPIC_BASE_URL` environment variables. The resulting `chatClient` is the object that the berth-booking code receives.